Argument order matters when you ask Claude Code's `claude plugin eval` for JSON results. A value placed right after `--json` is read as the output path, so a target such as `.` in that position is taken for a file name:

```bash
# Target is read as the output path
claude plugin eval --json .

# Target first
claude plugin eval . --json
```

The first command fails with `--json output path must end in .json`. Moving the target ahead of the flag resolves it, and so does supplying `--json` with its own `.json` path.